**Is Claude Cowork out of preview? And does it run on Windows?**

Claude Cowork is generally available, and it runs on Windows. On April 9, 2026, Anthropic announced that Claude Cowork was generally available on all paid plans. That same day, Claude Cowork and Claude Code on Desktop both became generally available on all paid plans on macOS and Windows. You get them through the Claude desktop app, which is downloaded at claude.com/download.